The maintainer of an open-source gateway for Claude traffic labels each route with its data handling status. One app behind the gateway, a travel itinerary planner, injects new operator rules partway through its chats, and the maintainer is unsure which route that traffic belongs to.

Those rules are mid-conversation system messages, and they travel in ordinary Messages API requests. The endpoint named for their data handling eligibility is `/v1/messages`, used with `role: "system"` messages in the `messages` array. Two statuses attach to that combination: eligible for zero data retention, with restrictions applying to Covered Models, and eligible for HIPAA.

The maintainer can therefore put the label on the existing `/v1/messages` route and recognize the feature by an entry whose `role` is `"system"` inside `messages`. That entry is distinct from the top-level `system` field, which carries instructions that apply from the very start.